**Matching answers to a server's requests during an MCP task**

While executing an asynchronous task, a server may have requests for the client that must be fulfilled before work proceeds. Each one is stored under a key, and the key is an arbitrary identifier whose job is to pair a request with its response. The field holding these keyed server-to-client requests is `inputRequests`, found on `InputRequiredTask`, a task with status `input_required`. It is defined in the Model Context Protocol (MCP) Tasks Extension proposal SEP-2663 (created 2026-04-27, Final), a record of the accepted design that excludes later protocol changes.